An organization owner at an agency changes a Claude Code setting on the **Config** page of Claude for Government at mid-morning. Forty analysts already have terminals open, and she wonders whether IT must copy a file to every laptop.

No file copy is needed for that change. The Claude Code command-line tool, which is in early access in Claude for Government, fetches the organization's settings before each start and hourly while it runs. An analyst who starts a new session gets the change at that start, and a running session gets it through the hourly fetch.

One condition applies: only a gateway sign-in delivers these settings. That is the sign-in on the **Cloud gateway** screen, which shows the agency's gateway address. To check, a signed-in analyst runs `/status` inside Claude Code and confirms that **API provider** reads **Cloud gateway** and **Setting sources** lists **Enterprise managed settings (remote)**.